**My understanding is that the LOIS connector for Claude only sees what the person using it can already see in Filevine. Have I got that right?**

Yes. Everything in the connector for LOIS, Filevine's legal AI assistant, runs as the signed-in user. As a result, it reaches only the matters and documents that this user can already access in Filevine. If a person has no access to a particular matter in Filevine, asking about it through the connector in Claude will not reach that matter's documents either. The connector is also read only, so it cannot change anything in Filevine.